An operations lead at a private equity firm has been asked to get a deal team ready to follow Claude Academy's "Build financial models" use case. The analysts want to run its example on a live deal, and she needs to know what must be switched on before they begin.

The required context is three enabled connections: S&P Global, Daloopa and Box. These are connectors, which give Claude access to outside data platforms. Together the three let Claude reach the user's financial research stack, so it can work from current data without someone collecting it manually.

Connectors are found by browsing the connector library in Claude's settings, where tools from trusted financial partners are listed. Web Search, by contrast, counts as optional context for this use case. It adds current market context and historical scenario precedents.